Callum notices that a plugin his Claude Code deployment plugin relies on is missing from his machine. His first idea is to uninstall everything and start over.

That isn't necessary, because Claude Code installs a missing declared dependency (a plugin listed in another plugin's `dependencies`) at several moments besides the first `claude plugin install`. They include:

* running `/reload-plugins`
* an auto-update of the dependent plugin's marketplace
* running `claude plugin install` again on the dependent plugin
* running `claude plugin marketplace add`

In his open session, Callum types `/reload-plugins`. Two limits hold for every one of these operations: Claude Code never installs a dependency with a `command` source itself, and it never runs a dependency's `headersHelper`. He would have to install such a dependency himself.